The artifact named `anthropic-java` in the Anthropic Java SDK gathers two other artifacts and adds no logic itself. It depends on both and exposes their APIs. One is `anthropic-java-core`, which contains the core SDK logic and does not depend on OkHttp. The other is `anthropic-java-client-okhttp`, which does depend on OkHttp and exposes `AnthropicOkHttpClient` and `AnthropicOkHttpClientAsync`. A Gradle build declares the combined artifact this way:

```kotlin
implementation("com.anthropic:anthropic-java:3.27.0")
```